**Filling in the Microsoft 365 remote template in Claude Desktop on 3P. Is Client ID Anthropic's app ID, the one starting with 07c030f6?**

No. Client ID is the Application (client) ID of the desktop client app that you registered in your own Entra tenant. Anthropic's connector app ID belongs inside the scope string. The template, found under **Remote templates**, takes three values:

- **Client ID**: your desktop client app's Application (client) ID
- **Tenant ID**: your Directory (tenant) ID
- **Scope**:

```text
api://07c030f6-5743-41b7-ba00-0a6e85f37c17/access_as_user offline_access
```

On a FedRAMP or GovCloud deployment, a different connector app ID goes in that scope string. Ask your Anthropic representative for it, along with the connector URL for your deployment.